`oid` is the claim in a Microsoft Entra token that holds the user's stable object ID. A bootstrap endpoint for the Claude for Office add-in, meaning the admin-hosted HTTPS handler that returns configuration per user, should use it as the key for looking that user up. The email claims, `upn` and `preferred_username`, are a poor fit for the role because they can change, whereas `oid` doesn't.